Yesterday Dmitri, a game-engine programmer, pushed a dozen small changes and looked over several colleagues' work. Reading the raw history aloud at the morning meeting would take too long, and he needs the gist.

If source control is connected, the `/standup` skill in the Engineering plugin from Anthropic's knowledge-work-plugins repository handles this. The skill refers to the connector with the placeholder `~~source control`, and when it is available Claude is told to do two things. First, it pulls recent commits and PRs (pull requests), covering those opened, reviewed and merged, so Dmitri's review work is counted alongside his own code. Second, it summarizes the code changes at a high level. Dmitri types `/standup` and Claude gathers this automatically. Without the connector, he would describe the work himself and Claude would structure it.